Oleg's company, on a Claude Team plan, added its plugin through organization settings on claude.ai. His teammate sees it in her terminal, but it is absent from Oleg's Claude Code session.

A plugin that sits on a member's claude.ai account arrives in Claude Code as a synced plugin under specific conditions. It syncs in Cowork, and it syncs in terminal sessions where the member is signed in with their claude.ai account and is running Claude Code v2.1.273 or later. Oleg has two things to check: his Claude Code version, and whether he signed in with his claude.ai account.

If his terminal sessions don't sync from a claude.ai account, the organization should use Claude Code managed settings for him. Claude Code then installs the plugin on each machine that receives those settings.